**Am I right that Anthropic's Founder's Playbook has Launch stage startups using Claude Code, Claude Cowork and Claude together, each with its own role?**

Yes. Anthropic's Founder's Playbook says all three forms of Claude are in full use during the Launch stage and that they support one another, with each tool's outputs becoming inputs for the other two. The division of labor runs like this: Claude Code builds the product, Claude Cowork builds the company around it, and Claude helps operationalize the product and organizational knowledge. The playbook argues that the results compound, and that this combination is what makes the ultra-lean startup model structurally possible.